Paths in `allowedWorkspaceFolders`, the managed configuration setting that lists the folders users may attach in Claude Desktop on third-party (3P), support two kinds of expansion. A leading `~` expands to the user's home directory, so an entry like `~/Documents/Claude` gives each user a root of their own from a single profile. A path may also reference one of a fixed set of environment-variable tokens, such as `%OneDrive%` or `%USERNAME%`. An entry adds no folder if it references any other `%VAR%` or a variable that is unset on the device.